The owner of a two-van plumbing business has just finished closing April's books with Claude and has a job to get to. She wants to know how the month went without opening a workbook.

The close-month skill in Anthropic's Small Business plugin (in the GitHub repository anthropics/knowledge-work-plugins) covers this with a recap. The skill runs a month-end chain: it reconciles the ledger, forecasts cash off the closed books, and publishes a close packet. It tells Claude to end the run with a single paragraph that contains revenue and margin, the gaps still open, the midpoint of the 30-day cash forecast together with its top risk, and the file paths. From that paragraph the plumber learns what she earned, what remains unfinished, what the next 30 days look like, and where the files were saved.